How many tokens were used, how many dollars were billed, and which API keys were involved? Claude API developers gained a view of all three on June 27, 2024, when Anthropic's Developer Console began breaking down API usage and billing by dollar amount, token count, and API keys. The breakdowns appeared in two new tabs, one named Usage and the other named Cost.